A recruiter notices that Claude Desktop stops for her go-ahead whenever it is about to change something in Outlook. For some actions she is offered an approval that carries forward, yet accepting an interview invitation asks her every time.

This is how the local Microsoft 365 connector treats write tools, the tools that take actions. By default, outside Auto mode, Claude asks the user before each call to one. The prompt can offer an approval that lasts beyond one call (Claude Desktop 20.12914.0 or later), except for eleven tools: `outlook_delete_event`, `outlook_respond_to_event`, `outlook_set_vacation`, and the eight send tools. Answering an invitation uses one of the eleven.

Administrators can change a tool's approval state with `toolPolicy` in the connector's entry. A Code session in bypass permissions mode differs: version 20.12914.0 or later calls every write tool except those eleven without asking.